**`500` errors with a plain-HTTP authorization server (C# MCP server)**

Requests to a C# Model Context Protocol (MCP) server fail with `500` if its authorization server metadata URL isn't HTTPS. The cause is ASP.NET Core's JWT (JSON Web Token) bearer authentication, which fetches that metadata only over HTTPS. While developing against a local authorization server that uses plain HTTP, you can lift the restriction inside `AddJwtBearer` with the line below. Keep this setting out of anything other than development.

```csharp
options.RequireHttpsMetadata = false;
```